An aquarium-supply shop's chat assistant shares one request template across features. Someone added a setting that discards Claude's earlier reasoning from long conversations, and now the simple order-status feature on Claude Opus 4.7 returns a 400 error on every call.

That setting is thinking block clearing, configured through the `context_management` field of the Claude API. It requires thinking to be on, and it returns a 400 error when thinking is off. Claude Opus 4.7 has thinking off when a request has no `thinking` field, which is how the order-status feature was written. There are two fixes. The feature can drop thinking block clearing from its `context_management` settings, or it can turn thinking on:

```json
{"thinking": {"type": "adaptive"}}
```

Sending `{"type": "disabled"}` also means thinking is off, so it fails the same way when clearing is configured.